Upcoming regulations can be laid out on a timeline, chosen according to what a company does and where it operates, and ranked by impact with links to sources; in Anthropic's Claude for Legal gallery of interactive tools, this is the Regulatory horizon scan artifact. For teams that want owners, next steps, and next deadlines for open matters in one place, assembled from engagement letters, emails, or spreadsheets, the gallery offers the Matter board artifact.